On a busy Monday, an operations manager named Hana sees Claude answer her Slack request with "Still waiting for available capacity." She messages her admin to ask which setting broke. Their organization runs Claude Tag sessions on an Anthropic-hosted environment.

Nothing needs changing. On an Anthropic-hosted environment, the message means capacity is temporarily busy or the session is taking longer than usual to start. The session has been created, it is queued, and it normally starts on its own, so the right move is to wait. If Hana has more to add, she replies in the same thread, since a new thread would only queue a second session. Should the session never start, Claude posts a "Session failed to start" message instead. This advice doesn't carry over to self-hosted environments, where the same message means no runner has claimed the session.